Service accounts are the non-human identities in Claude Platform's Workload Identity Federation (WIF): a token obtained through federation acts as one of them. Their IDs begin with `svac_`. To create one with the Admin API, authenticate with an `org:admin` OAuth token, supply a `name`, and set `organization_role` to `developer`. The create endpoint responds with the new account, including fields such as these:

```json
{
  "id": "svac_...",
  "name": "inference-worker",
  "organization_role": "developer",
  "created_at": "...",
  "type": "service_account"
}
```